Accuracy, currency and subsequent history are the three things to confirm in Westlaw, CourtListener or a firm's own research platform before trusting a cited statute, regulation, delegated act, guidance document or case in an AI regulation gap analysis. The check is needed because an AI model produced the citations and they have not been verified against primary sources. This warning comes from reg-gap-analysis, a skill in the ai-governance-legal plugin of Anthropic's claude-for-legal repository.